**`agent_toolset_20260401.configs` in the `anthropic_beta_agents` data source**

`items.tools.agent_toolset_20260401.configs` is an Attributes List in the `anthropic_beta_agents` data source of the Anthropic Terraform provider, which is in public beta. Each of its entries has eight read-only nested attributes, one for each tool: `bash`, `edit`, `glob`, `grep`, `read`, `web_fetch`, `web_search` and `write`.

```text
items.tools.agent_toolset_20260401.configs  (Attributes List)
  bash        (Attributes)
  edit        (Attributes)
  glob        (Attributes)
  grep        (Attributes)
  read        (Attributes)
  web_fetch   (Attributes)
  web_search  (Attributes)
  write       (Attributes)
```